**Q: Where do Anthropic's test questions for its analytics agent come from? Someone writing them all by hand?**

Claude does much of the generating. According to its June 3, 2026 article, Anthropic deploys two kinds of offline evals (question/answer pairs) for its analytics agent. Dashboard-based evals cover the most common stakeholder questions; Claude auto-generates them and humans then validate them. Long tail evals cover the rest of the domain: the team feeds Claude business context such as roadmaps and table docs, and has it generate plausible questions. There is also a continuous third input. Each time a stakeholder corrects the agent in a thread, the data team harvests that correction as a candidate eval.